**The tool runner loop as the place to catch parse failures**

The tool runner (beta) in the Python and TypeScript Claude SDKs is consumed by iterating over it. If a tool sets `eager_input_streaming` and its streamed JSON cannot be parsed at all, the SDK's parse error emerges from that iteration, so the loop is what the client wraps. An error `tool_result` is not possible here: the failure precedes completion of the `tool_use` block, and the client has no `tool_use_id`. The request is re-issued, with a cap on attempts.